`client.Messages.New`, given a context and an `anthropic.MessageNewParams`, carries out a full single-turn exchange with the Claude API in the Anthropic Go SDK. The reply arrives as content blocks, so printing it means checking `err` and then picking out the text blocks:

```go
message, err := client.Messages.New(context.TODO(), anthropic.MessageNewParams{
	MaxTokens: 1024,
	Messages: []anthropic.MessageParam{
		anthropic.NewUserMessage(anthropic.NewTextBlock("What is a quaternion?")),
	},
	Model: anthropic.ModelClaudeOpus5_6,
})
if err != nil {
	panic(err.Error())
}
for _, block := range message.Content {
	if textBlock, ok := block.AsAny().(anthropic.TextBlock); ok {
		fmt.Println(textBlock.Text)
	}
}
```